A kitchen renovator who wants choices at every price level can request 3-5 options apiece for countertops, cabinets, flooring, backsplash and hardware, across budget, mid-range and premium tiers. Each option should come with its brand, price, quality rating and investment priority. The results go into a workbook with four parts: a style guide giving the color palette as hex codes, a material database, three packages whose formulas calculate automatically, and an ROI sheet for return on investment. This is the sample prompt that Claude Academy gives for using Claude in "Turn inspiration into design plans."